An office manager at a small architecture firm has to arrange lunch for a team meeting. He doesn't yet know which restaurant to use, he wants to look at a few menus side by side, and the order will need some adjustments before he pays. His question is how much of that can happen in one place.

According to its listing in the Claude marketplace, the Order by Cash App plugin covers four steps, all within the Claude conversation:

1. Discover nearby restaurants.
2. Compare menus.
3. Customize the order.
4. Check out.

Those steps run from the first search to the end of the purchase, so the manager can find candidates near the office, weigh their menus against each other, adjust what he is ordering and complete checkout in the same chat. The listing sums it up as happening "all in the conversation."